A two-person game studio ships next week. Their Rust dialogue tool talks to Claude through the old community-built `anthropic` crate, and Tomasz has heard that this library is archived. He has no time for a rewrite and is thinking about copying its code into the studio's repository.

He doesn't need to. The community-built SDK, which covers versions 0.0.9 and below, is archived but remains usable. Tomasz keeps it by declaring this dependency:

```toml
anthropic = "0.0.9"
```

The version matters because the same crate name now carries a different library. As of 0.1.0, `anthropic` is the Anthropic SDK for Rust, maintained by Anthropic and in public beta, with an API that differs from 0.0.x. After the launch, moving to it will mean adapting the tool's code to that new API.